"Did anyone actually invite me?" asks a new hire in a help desk ticket. The technician, Marisol, usually answers such questions by downloading every invitation, lowercasing all the addresses and searching through them.

The Claude API makes that unnecessary. List Invites (`GET /v1/organizations/invites`, in the beta organization API) has an optional `email` query parameter that filters by the address the invite was sent to. Matching is normalized and case-insensitive, the same way the `email` filter on the Users list works, so `User@Example.com` typed in the ticket still finds an invite sent to `user@example.com`.

```bash
curl -G https://api.anthropic.com/v1/organizations/invites \
    --data-urlencode 'email=User@Example.com' \
    -H 'anthropic-version: 2026-10-21' \
    -H "Authorization: Bearer $ANTHROPIC_API_KEY"
```

The value must be in email format. With no `statuses[]` filter supplied, pending, accepted and expired invites can all appear in the results.